**Q: What happens if I ask claude-for-legal's brief drafter for something that cuts against our own theory of the case?**

The brief-section-drafter skill in Anthropic's claude-for-legal repository tells Claude to stop and flag the contradiction. Before writing, it runs a theory check, which asks what this part of the brief must accomplish for the case theory. A statement of facts should frame the story so that the theory is the natural reading. An argument should connect the law to the facts in a way that supports the theory. When the planned draft would contradict the theory, the skill reasons that either the theory or the drafting approach is wrong, and its instruction is "Flag it, don't paper over it."